Run against an unpacked Word document, `scripts/comment.py` from the docx skill in anthropics/skills takes the directory as its first argument and the comment text as its second. The `--parent` option supplies the ID of a parent comment. In the skill's example, a first comment about a fees cap is added, and a second comment reading "Agreed" names comment 0 as its parent.

```bash
python scripts/comment.py unpacked/ "Fees & expenses cap is too low"
python scripts/comment.py unpacked/ "Agreed" --parent 0
```